Two postdocs sharing an office each ran an automated proof attempt, and in each run a counterexample killed the main target. One run ended there. The other kept going, and they want to know why.

The difference is who chose the target. In the math-proof plugin's siege skill (`/math-proof:siege`), the judge sub-agent tags the headline goal with `[GOAL]` in the claims ledger. A REFUTED `[GOAL]` line ends the run only when the problem itself posed that claim. The first postdoc had submitted a fixed conjecture, so its disproof could end the run.

The second had asked an open-ended question about extending a known result, so the judge chose the goal itself in round 1. For a goal chosen that way, the plan brief says a refutation means replacing the goal and continuing: the judge retracts the old `[GOAL]` line and writes a new OPEN one.